Priya builds a property inspection assistant in which a surveyor uploads photos room by room and asks questions along the way. Early replies start quickly, but by the thirtieth photo each request carries many megabytes and the answer takes longer to begin. She already uses prompt caching.

Message threads, a beta feature of the Claude API, fit this symptom. Caching stops the model from reprocessing the prefix, but every call still uploads the whole conversation for the API to validate and tokenize again. A thread keeps the conversation on the server, so later calls send only their new messages. The benefit increases as a conversation fills with images, documents, or hundreds of tool results.

Priya passes the beta flag `message-threads-2026-08-12`, sends `"thread": {"type": "create"}` with the first full request, and then uses `"thread": {"type": "continue", "previous_message_id": previous.id}` on later ones.